`cma-server-admin list-keys` lists the keys of one environment in self-hosted Claude Managed Agents. Environment keys are what workers authenticate with, and a database restore reverts them. Run the command from the old archive's top directory, piping in your API key:

```bash
echo "$ANTHROPIC_API_KEY" | ./cma-server-admin list-keys \
  -base-url http://127.0.0.1:8400 -env env_01595EKxaaTTGwwY3kyXdtbs \
  -key-file - -all
```

The `-env` flag takes a single environment ID. To cover every environment, get the IDs from `ant beta:environments list` and repeat the command for each.